After checking her cash and approving reminders to late clients, a cleaning company's owner needs to see what each worker is owed and whether the total will clear. In the plan-payroll skill of Anthropic's Small Business plugin, this is Step 3, where Claude invokes the payroll-prep skill.

Three inputs go in: the pay period, the roster and the cash verdict from Step 1. She receives a run sheet laid out person by person, every anomaly flagged against the person it belongs to, totals, and the cash needed on the pay date. The payroll-prep skill owns the period setup, hour totals, anomaly checks and books sync.

The forecast is carried forward, not recomputed. When payroll-prep reports whether the run clears, it uses the forecast the chain already produced, plus anything Step 2's reminders are expected to collect.